**My Agent SDK program calls `interrupt()`, and my Claude Code Interrupt hook logs `source` as `user`. No human touched it, so shouldn't that be `system`?**

`user` is correct. In the `Interrupt` hook input (Claude Code v2.1.335 or later), `user` covers a person stopping the turn and also any request that doesn't say who sent it. An Agent SDK `interrupt()` call belongs to that second group.

The other two values are narrower. `system` means a hook, plugin, permission check, or service stopped the turn; a PermissionRequest hook that sets `interrupt` to `true` is one example. `session` means Claude running in another session stopped it. So a `matcher` of `user` will catch your SDK interrupts along with `Esc` presses.